`verify-sandbox` checks a sandbox against the ceiling, the signed policy limit, in the `openshell-policy/` demo of anthropics/claude-quickstarts. A reused or stopped sandbox that no longer proves inside the ceiling, or that a stop locked down, is replaced by one with a freshly proved policy and an empty `/workspace`. With no verdict, `verify-sandbox` keeps the sandbox and runs nothing. `error` or `inconclusive` means `openshell-prover` is missing from PATH or timed out. `unsupported` means a rule cannot be proved, most often one approved by hand; remove it with `openshell policy update`, or delete the sandbox and lose its `/workspace`.